Share with groups is a distribution control in Claude Enterprise that lets members share a skill or plugin with an entire group at once. A skill packages a workflow for Claude, and a plugin bundles skills with other components. The setting is off by default. It also depends on the receiving group: members can share only with a group that has "Share resources with this group" turned on.